The new Organization settings menu in Claude is a reorganized navigation menu that is arriving on Team and Enterprise plans. It affects how people find their way between pages in Organization settings, the area that holds options for a whole organization. Three things stay exactly as they were when the menu arrives: the organization's settings, its permissions, and any saved links. A link that someone saved to a settings page under the older menu is therefore unchanged.